The dispatcher's log identifies the sessions whose `/workspace` volumes an upgrade from 0.16.0 or earlier can delete, in self-hosted Claude Managed Agents on Kubernetes. The dispatcher is the component that manages an environment's sandboxes. While the old release is running, run this once for each environment, replacing `cma` with that environment's namespace:

```bash
kubectl -n cma logs deployment/cma-dispatcher --since=6m \
  | grep "could not check the claim's session" | grep "403 Forbidden"
```

The session appears after `session_id` on every matching line. These lines are written every 5 minutes, so a missing session means waiting and running the command again.